# Eligible, Linked, Granted, On: Stages of Enterprise Frontier Safeguards on Claude Platform

"We have EFS" can describe several different situations. Enterprise Frontier Safeguards (EFS) is a beta offering that only companies approved by Anthropic can turn on, and on Claude Platform it helps to separate four stages.

The first is *eligibility*, which is all that approval confers. An eligible company still has to accept the terms and set up a workspace before EFS is on.

The second, *linking*, happens per organization. A company can hold several Claude organizations, and each one that will use EFS must first be linked to the company in the Verification Portal, Anthropic's site for applying to programs. The company can't remove a link by itself, so the list deserves a decision in advance. The setup prompts might not offer an organization that the company needs. When that happens with no explanation given, support is the place to turn.

The third is *access*, which follows acceptance of the terms. Its visible marker is in the Claude Console: the **Programs** page at platform.claude.com/settings/programs shows **Configure**. Like linking, accepting the terms can't be undone by the company itself.

The fourth stage is having EFS *on*, which not every company with access needs, because the same terms also cover Enterprise Data Controls:

| The company uses | After **Configure** appears |
| --- | --- |
| EFS | It continues by adding cloud resources. |
| Only Enterprise Data Controls | It isn't required to provide a storage bucket of its own. |

A company that sees **Configure** but hasn't yet set up a workspace therefore has access without having EFS turned on.